Whether the MCP client gets to see the user's data is the main difference between the two ways a Model Context Protocol server can ask a user for input under the 2026-07-28 specification. When structured answers are gathered in-band, optionally validated against a schema, and visible to the client, the elicitation uses `"form"`, or form mode. When the user is instead sent to an external address, the interaction happens out-of-band and only the URL reaches the client, the elicitation uses `"url"`, or URL mode.